`shares` and `installation_settings` are two separate sub-resources of a plugin in the Claude Enterprise Plugins API, and each plugin has only one of them. Shares exist on member-owned plugins and are read with `GET /v1/organizations/plugins/{plugin_id}/shares`. Installation settings exist on organization-owned plugins and are read with `GET /v1/organizations/plugins/{plugin_id}/installation_settings`. Calling the shares endpoint for an organization-owned plugin returns `404`, and the installation-settings endpoints return `404` for a member-owned plugin. Both reads require an Enterprise Admin API key with the `read:plugins` scope.